To change instructions or tools mid-conversation without risking a 400 error from the Claude API, make the change by appending a message. Editing in place is the hazard: rewriting the system prompt, altering an earlier message, modifying a tool definition or adding the web search tool invalidates the thinking blocks after the edit, and a request that returns those blocks can fail. This applies to models with preserved thinking.